**Do I have to estimate how many tokens a Claude call used, or does the API tell me?**

It tells you. A Claude Messages API response includes a `usage` object, with the input count in `usage.input_tokens` and the output count in `usage.output_tokens`. They are two separate numbers, so read each on its own. In a shell, with the JSON from a non-streaming cURL request saved in `response`, `jq` pulls them into variables:

```bash
input_tokens=$(echo "$response" | jq -r '.usage.input_tokens')
output_tokens=$(echo "$response" | jq -r '.usage.output_tokens')
```

Use `jq` rather than `grep` or `sed` for this, since regex parsing of JSON breaks on quotes, escapes or multi-line content.